**Subscribing to remote video changes in React and cleaning up (Zoom Video SDK for Web)**

Following other participants' video in a React component takes a listener that is added and later removed. Adding it is `client.on('peer-video-state-change', handleVideoChange)`, with a handler that attaches video when the action is `'Start'` and detaches it otherwise. Removing it is the function that the effect returns, `() => client.off('peer-video-state-change', handleVideoChange)`. The partner-built Zoom plugin's Video SDK Web reference puts both in a `useEffect` that depends on `[client, stream]`, kept apart from the effect that attaches the local user's own video.